Roughly 30% more tokens for the same text: that is the difference between the tokenizer introduced with Claude Opus 4.7 and the models that preceded Claude Opus 4.7. Claude Fable 5 and Claude Mythos 5 adopted this tokenizer when they launched on June 9, 2026. How large the increase is for a given application depends on its content and workload shape. To get real numbers for its own prompts, a developer sends them to the token counting API with `model: "claude-fable-5"`.